# Design Note: Long Inputs and Very Long Outputs With Claude

**Requirement.** A publishing tool reads a 400k-word archive and generates a companion volume that may run to 200k tokens in a single response.

**Input side.** The context window is 1M tokens on Claude Fable 5.2, Claude Opus 5.6, Claude Sonnet 5.6 and Claude Haiku 5.5. How much text that holds depends on the tokenizer. On the current one, introduced with Claude Opus 4.7, 1M tokens is about 555k words or 2.5M Unicode characters, so the archive takes roughly 720k tokens. Models that predate this tokenizer fit around 750k words in 1M tokens; 200k tokens is roughly 150k words.

**Output side.** All four latest models cap output at 128K tokens on the synchronous Messages API, which is too little for a 200k-token response. The Message Batches API supports up to 300k output tokens with this beta header:

```
output-300k-2026-03-24
```

The header applies to Claude Opus 5.5, Claude Opus 5, Claude Sonnet 5.5, Claude Sonnet 5, Claude Haiku 5.5, Claude Opus 4.8, Claude Opus 4.7, Claude Opus 4.6 and Claude Sonnet 4.6. Claude Fable 5.2, Claude Opus 5.6 and Claude Sonnet 5.6 are absent from that list, leaving Claude Haiku 5.5 as the only latest model on it.

**Options.**

1. Run a listed model through the Message Batches API with the beta header. Batch API requests cost half the base price.
2. Split the volume into responses of at most 128K tokens, which any of the four latest models can produce.

Base input / output prices per million tokens are $8 / $40 for Claude Fable 5.2, $4 / $20 for Claude Opus 5.6, $2 / $10 for Claude Sonnet 5.6, and from $0.10 / from $0.50 for Claude Haiku 5.5.